Who has to answer the call decides how a Claude Managed Agents agent gets a new capability. If the job names an outside service, say Slack, GitHub or Linear, the fit is an MCP server, along with its credential (an API token from Linear, in Linear's case). If the developer's own application must respond, the fit is a custom tool: the developer declares its name, description and input schema and supplies the handler code.